An endpoint administrator at a law-school library pushed a policy to staff computers so that usage records would include the arguments passed to tools. Records from Cowork sessions on those computers now show them, but records from chats look unchanged.

The two content settings in Cowork monitoring (Team and Enterprise plans) reach different sessions. The `otlpContentCapture` managed configuration key is deployed per device. Cowork sessions that run on that device follow it, and Cowork sessions that run in the cloud and start from Claude Desktop on that device can follow it too. A chat in the unified Claude experience ignores the key and follows the organization's **Content capture** checkboxes. To cover chats, someone with a role such as Owner selects **Tool inputs** in **Organization settings > Data and privacy**. Those checkboxes aren't available to every organization yet.